Means-plus-function handling in the `/claim-chart` skill of Anthropic's claude-for-legal repository applies to every "means for [function]" phrase and every non-structural functional term in a patent claim. The skill places these under §112(f), where the scope is the structure disclosed in the specification plus equivalents. Claude is told to cite the corresponding structure by column and line. If the specification fails to disclose structure, Claude is to flag the element `indefinite-112f`.